**Q: I assumed MCP content annotations were widely used and here to stay. Should I think again?**

Both assumptions are shaky. Content annotations in the Model Context Protocol (MCP) specification declare the intended audience and priority of a piece of content. According to the MCP roadmap of 2026-11-16, most implementers haven't adopted them and may not be aware of their purpose. The roadmap's "primitive annotations" item, assigned to the Core Primitives Working Group, leaves the outcome open. Applying annotations to tool results and resources could resolve the visibility confusion described in SEP-2200 (a SEP is a Specification Enhancement Proposal). If they turn out not to be useful, the roadmap says that deprecating them should be considered. It announces no decision either way.